**Q: Can my Claude Code artifact load a charting library or a custom font from the web?**

It can, but only from a short list of hosts. An artifact is the live, interactive web page that Claude Code publishes from your session to claude.ai, and each one is served under a strict Content Security Policy (CSP) that limits what the page can do. Typefaces can come from Google Fonts. Scripts can come from six public CDN hosts: cdnjs, Tailwind, jQuery, unpkg, Plotly, and selected paths on jsDelivr such as `/npm/`. A charting library served from one of those hosts loads, while a script from any other host is blocked. For jsDelivr, the path matters, because only selected paths are permitted.